A newsroom's command-line fact-sheet tool submits a request to its assistant, loads a few display settings, and only then starts listening for output. Reporters notice that whatever happened during those first moments never appears on screen.

The tool runs a Claude Managed Agents session and reads it over the SSE (server-sent events) stream. That stream delivers only events that occur after it opens, so anything in the gap between sending and connecting is missed. The remedy is called "stream-first": open the stream, then send. In the Anthropic Go SDK:

```go
stream := client.Beta.Sessions.Events.StreamEvents(ctx, session.ID, anthropic.BetaSessionEventStreamParams{})
defer stream.Close()

_, err = client.Beta.Sessions.Events.Send(ctx, session.ID, params)
```

Here `params` is the `anthropic.BetaSessionEventSendParams` that holds the user message. Once both calls are made in this order, the tool loops on `stream.Next()` and reads each event with `stream.Current()`.